**A Claude Code conversation was summarized while you were away**

If you step away from a Claude Code session and later find its history replaced by a summary, the cause may not be a filling context window. Nearing the auto-compact window, the point of fullness that triggers the automatic pass, is one reason Claude Code compacts without being asked. Leaving the conversation untouched can be another. That second case is called idle compaction.